In the Claude marketplace, the Verified developer tier tells a user that Anthropic has verified the identity of the developer behind a plugin. One plugin carrying this tier sits under both the Marketing category and the Websites category and works with popups and forms in Poptin. That listing, made by Poptin, is Pop Ups & Forms - Poptin.